An operations analyst named Oren added a plugin to his company's catalog, in a repository whose large-file rules happen to sweep up JSON files. The catalog loads and the folder is there on the git host, yet nobody can find the plugin in the app.

One cause of a plugin missing from the **Plugins** page in Claude Desktop on 3P is that its `plugin.json` is stored in Git Large File Storage (LFS). For marketplace plugins, Claude Desktop doesn't fetch LFS files and installs a placeholder in their place.

Oren can confirm this by searching the repository's `.gitattributes` files for `filter=lfs`. If the rule covers `plugin.json`, the repository's owner removes those lines, runs `git add --renormalize .` in a clone holding the full files, commits, and pushes. Any pinned commit then needs updating.